**`.mcp.json` example: `alwaysLoad` on an HTTP server**

This `.mcp.json` entry for Claude Code defines an HTTP MCP server named `core-tools` and exempts it from tool search deferral:

```json
{
  "mcpServers": {
    "core-tools": {
      "type": "http",
      "url": "https://mcp.example.com/mcp",
      "alwaysLoad": true
    }
  }
}
```

The `alwaysLoad` field sits inside the server's own object, beside `type` and `url`. The tools of `core-tools` load into context without a search step, while other servers remain deferred and have their tools discovered on demand.